**Troubleshooting: someone can't open a Claude artifact you shared**

*They were invited by email (beta on Pro, Max, Ultra, Team, and Enterprise).*

- Confirm the steps. The recipient clicks "View invitation" in the email from Claude, signs in to Claude in a web browser with the address the invitation went to, and clicks "Accept and open." To return later, they reuse the email link or a bookmark.
- Check the sender. Pending invitations stop working when the person who sent them leaves the organization or loses edit access. Recipients who accepted earlier aren't affected until someone removes them.
- Ask whether an owner turned off email invitations. While the setting is off, invitees are locked out. Accepted invitations survive, and pending ones still expire 30 days after sending. Colleagues at a company-verified domain keep access while they're signed in to another organization under the same parent organization and "Email invitations within your parent organization" is on.

*The artifact is shared with the whole organization.* Only people signed in to that organization can open it.

*They have an "Anyone with the link" URL.* Such a link normally works for whoever holds it, outsiders included, and most artifacts shared this way need no Claude account. There are several exceptions:

- Docs and sheets open only for people signed in to Claude, and those people can only view them.
- Some other artifacts withhold part or all of their content until the visitor signs in.
- On Team and Enterprise plans, these links stop working when an owner turns off External sharing and resume when it's back on. An artifact that an owner has allowed individually keeps working.